On his first day with Claude next to his browser, a property manager named Wen expects to confirm every click. Instead Claude moves through a maintenance portal on its own and stops only once to ask him a question.

This is how the side panel of Claude in Chrome, the Google Chrome extension for paid plans, starts out. Its initial mode is "Automatically approve." In that mode Claude works continuously, reviews each action for safety, and pauses to ask when something needs the user's approval.

Wen can switch to a different mode, and he won't need to repeat the change each morning, because the side panel keeps his choice for future sessions. The Claude in Chrome permissions guide covers the modes in more detail. The extension remains risky even with Anthropic's safety classifiers.